**Honestly confused here: if I turn on dynamic workflows, who decides the phases and merges the results, me or Claude?**

The agent does. With dynamic workflows in Claude Managed Agents (beta), the agent writes the workflow itself: a program that runs many agents in phases and combines what they return. The server then carries out that program in the background as a workflow run. While the run proceeds, the agent is free to keep working on something else or to end its turn.

Your part is configuration. Set `multiagent` to `{"type": "multiagent_20261001", "workflows": {"type": "enabled"}}`, add a `system` prompt line that says when to start a run, and give the session a budget, because every agent in a run uses tokens. Amazon Bedrock doesn't accept this type, so runs aren't available there.